**Q: If I run /portfolio-rebalance-review on a household, will Claude actually put the trades in?**

No. The portfolio-rebalance-review skill in Anthropic's Claude for Financial Advisors plugin lists trade execution as out of scope. Its instructions have Claude prepare a draft rebalance plan for the advisor to review and never place an order. Every buy and sell in the output belongs to that draft, which the skill describes as "one plan for the advisor to weigh, not advice." You get a single plan by default. An alternative approach, such as using contributions only or rebalancing to the edge of the allocation band rather than to target, is drafted only if you request it, and it is placed beside the plan already written.